To see how a compound performs against a biological target in numbers, a researcher needs values such as IC50, EC50, Ki, or Kd, plus enough context to judge them. Claude can pull these measurements from the ChEMBL database together with the description of each assay, pChEMBL scores, confidence ratings, and references to peer-reviewed journal literature. In the ChEMBL connector, that retrieval is handled by the `get_bioactivity` tool.